A solo founder making software for bike repair shops realizes that his codebase has grown every day for a month, although he has not confirmed that shops want it. He never decided to skip that step.

Anthropic's Founder's Playbook names this trap premature scaling: committing to a product path before validating that the path is worth committing to. It calls this a long-standing startup killer and says AI has made it dramatically easier to fall into without noticing. An agentic coding assistant, in the Playbook's account, will generate, test, debug and refactor a codebase around a fundamentally flawed premise with exactly the same enthusiasm it brings to a great idea. As it tells founders, "The intelligence in the system is yours."

Its "prime directive" for the Idea stage is keeping sense-making ahead of building. For this founder, understanding the shops' problem has to catch up before the code grows further.